`claude import`, the Claude Code command for carrying configuration over, stays unavailable when Claude Code is used through Amazon Bedrock, Google Cloud's Agent Platform, Microsoft Foundry, Claude Platform on AWS, or a Claude apps gateway. The command is turned on by a feature flag fetched from Anthropic, and Claude Code doesn't fetch feature flags in those sessions. Running it there prints that `claude import` "is not yet available in this build".